**A better method than cropping screenshots**

Sofia, a product manager, takes screenshots of the charts Claude draws in its replies and crops them by hand for her weekly deck. One funnel diagram she would like to keep refining for months.

These charts are custom visuals, a beta Claude feature on web and desktop, and they aren't saved automatically. Claude offers three ways to keep one:

- **Copy as image** grabs a static snapshot for notes, slides or a quick paste.
- **Download** saves the visual as an .svg or .html file.
- **Save as artifact** converts it into an artifact, which is persistent and can be kept, published and iterated on over time.

For the weekly deck, Copy as image replaces her screenshots. When she wants a file on her computer, Download fits. The funnel diagram she plans to keep developing belongs under Save as artifact.